**I already have Claude Desktop open. Can I pull in yesterday's Claude Code terminal conversation from there, without going back to the shell to launch anything?**

Yes, the Code tab has a `/resume` command for this.

1. Close the session in the terminal.
2. Type `/resume` in the Desktop prompt box. Desktop lists the sessions that you started from the CLI on this computer.
3. Find the one you want. You can search by title, folder, or branch, and preview where each session left off.
4. Select it, and the session continues in the app.

The limit is the session type. In Desktop, `/resume` is available only in local sessions, so you can't use it in SSH, WSL, or cloud sessions.